An operations lead at a logistics firm writes a short monthly note telling colleagues which new Anthropic features matter to which teams. She comes across a changelog entry titled "See your changes in a diff panel in Claude Code" and needs to know where the feature lives and who should hear about it.

The entry's own labels settle both questions. Anthropic's changelog lists its surface, meaning the place where the feature is used, as the CLI, the command-line interface. It lists the department as Engineering.

She files the item under the developers' heading and describes it accurately: in fullscreen mode, toggling `/diff` in Claude Code opens a panel beside the conversation that shows uncommitted changes as Claude edits. Anthropic says this lets people catch a wrong turn early without running `git diff`.